Recurring scheduled tasks in third-party (3P) deployments of Claude Desktop got a longer retry window in v4.16336.0 (2026-11-03). When the inference provider can't be reached, they retry for up to about three and a half hours, up from about one. Claude sends a notification for the first failure and for the final outcome, and also when tasks are waiting for the user to sign in again.